`key` and `zoom` are two member tools of Claude's computer use toolset (`computer_toolset_20260801`). `key` presses the key named in `text` as many times as `repeat` specifies, so this input presses Tab four times:

```json
{ "text": "Tab", "repeat": 4 }
```

`zoom` inspects an area of the display at full resolution. Its `region` lists the top-left and bottom-right corners as `[x0, y0, x1, y1]`:

```json
{ "region": [100, 200, 400, 350] }
```